To be safe, the lead of a podcast-summarizing service tells reviewers that answers written on day seven are probably late, since Anthropic doesn't pick them up right away. Her tracker marks any request that closes on day eight as a missed deadline.

The tracker measures the wrong moment. Under Enterprise Frontier Safeguards (beta), a team has 7 calendar days to respond to a Safety Case, which is Anthropic's request to investigate a set of messages. A valid response file written to `review-responses/<case_id>.json` (the Amazon S3 path) within those days counts, even if Anthropic's scheduled check reads it afterward. The tracker should compare the deadline with the time the file was written.

Two limits apply. Only a valid file counts, and Anthropic doesn't report an invalid one. Also, the `respond_by` time on a Safety Notice doesn't extend the 7 calendar days.